**Tunnels for local MCP servers**

A tunnel such as Cloudflare Tunnel or `ngrok` gives an MCP server on a developer's machine a public URL, which is then added to Claude as a custom connector. The public URL is needed because Claude reaches servers from Anthropic's infrastructure. Tunneling is also the recommended pattern for iterating on MCP Apps. Since a tunnel exposes the local server to the public internet, keep authentication enabled while tunneling and shut the tunnel down after testing.